Someone building an app for travelers with pets has live lookups working, but answers cite a forum full of outdated airline rules and ignore where the traveler lives. The developer wonders which settings exist.

In the Messages API, the settings sit on Claude's web search tool definition. Two fields identify the tool: `type`, a version such as `web_search_20250305`, and `"name": "web_search"`. Optional parameters include:

- `max_uses` caps the number of searches.
- `allowed_domains` includes results only from the listed domains.
- `blocked_domains` never includes results from the listed domains.
- `user_location` localizes results.

The two domain lists are alternatives, and sending both returns a 400 error. The pet app blocks the forum and passes a location:

```json
{
  "type": "web_search_20250305",
  "name": "web_search",
  "max_uses": 5,
  "blocked_domains": ["untrustedsource.com"],
  "user_location": {"type": "approximate", "city": "San Francisco", "country": "US"}
}
```